A travel startup runs several gateways in AWS, and integration developer Sofia cannot recall which one her booking agent on Amazon Bedrock is connected to. Her notes list two candidates.

Retrieving the agent settles the question. The Get Agent (Amazon Bedrock) endpoint of the Claude API beta, `GET /anthropic/v1/agents/{agent_id}`, returns the Managed Agents agent, and its example response has an `mcp_servers` array that lists MCP servers. The entry in that example has three fields:

```json
"mcp_servers": [
  {
    "gateway_arn": "arn:aws:bedrock-agentcore:us-east-1:111122223333:gateway/example-gateway-a1b2c3d4e5",
    "name": "example-mcp",
    "type": "aws_agentcore_gateway"
  }
]
```

The `type` is `aws_agentcore_gateway`, the `name` labels the server, and `gateway_arn` gives the gateway's Amazon Resource Name. Sofia compares `gateway_arn` with her two candidates. The name `example-mcp` also appears in the example's `tools` array as the `mcp_server_name` of an `mcp_toolset` entry.